**Why a turn can vanish from the helper's conversation**

A continue request can't remove a turn from a message thread, the beta Claude API feature that stores a conversation on the server for a short time. The SDK thread helper therefore abandons a thread in which a turn was refused. You still receive the response, but the messages given to that call are withdrawn, and the following turn creates a fresh thread from the earlier conversation. The signal for all this is `stop_reason: "refusal"`. It also applies to a stream that you stop reading once that stop reason has appeared.